Moving a workspace off a broken bucket can cost you the data that's waiting to be written. With customer-owned storage in the Enterprise Frontier Safeguards (EFS) beta, leave every workspace on the bucket and get it working within about 46 hours of the request. Anthropic retries in the meantime, but it stops by roughly the 72-hour mark after the request and then deletes what it couldn't deliver. That deletion is unrecoverable, and Anthropic-managed storage never receives the data from the failed write.